**`fable` in `inferenceModels`**

In third-party (3P) deployments, the value `fable` in the `inferenceModels` model list changed with Claude Desktop v4.23118.1 (2026-11-09): it requested the newest Fable model. The exception was a gateway whose `/v1/models` has an ID `fable` or a model tagged Fable. Requests could fail if the requested model wasn't served. To choose a particular model, keep `fable` in the list and add an entry with the model's exact ID and `anthropicFamilyTier` set to `fable`.